**Anthropic's privacy statement in the Claude Help Center**

The Claude Help Center, Anthropic's support site for Claude, carries a short statement of the company's position on privacy. It reads: "Anthropic respects the privacy of everyone that engages with our products!" The wording covers every person who engages with Anthropic's products and does not single out a particular product or plan. It appears in the article about where to learn more about Anthropic's privacy practices, just ahead of a pointer to the Privacy Center.